**I assumed only editors could save a copy of a shared doc in Claude Docs. Is that right?**

That isn't how it works as of December 2, 2026. In Claude Docs, viewers, commenters and editors can all export most docs that have been shared with them, and exporting gives them a saved copy. People invited from outside the sharer's organization can do the same. Someone with view access therefore doesn't need to be upgraded to editor in order to keep a copy. The qualifier to remember is that this applies to most shared docs, so it isn't a guarantee for every one.